A freelance developer has a fresh Windows laptop and a client who wants live video inside a mobile app. She wonders what has to be working before she touches any Zoom code.

The Flutter setup guide in the Video SDK skill of the Zoom plugin, a partner-built Claude plugin in Anthropic's knowledge-work-plugins GitHub repository, puts one step first: install and verify Flutter before wiring in the SDK. Its Windows example clones the stable branch and then runs two checks:

```bash
git clone https://github.com/flutter/flutter.git -b stable --depth 1 C:\users\dreamtcs\tools\flutter

C:\users\dreamtcs\tools\flutter\bin\flutter.bat --version
C:\users\dreamtcs\tools\flutter\bin\flutter.bat doctor -v
```

The folder shown is only an example install location, so she substitutes her own. If Flutter is not on PATH in her shell, meaning the shell cannot find the command by name, the guide says to use the full `flutter.bat` path for all commands.